**Pointing a whole Claude Enterprise organization at one collector**

To send Office agents telemetry for an entire Claude Enterprise (OAuth) organization to its own OpenTelemetry collector, an organization administrator enters the collector's base URL, preferably HTTPS as strongly recommended, and the add-in adds `/v1/traces` to it. That value is `otlp_endpoint`. If the collector needs authentication, headers written per the OpenTelemetry spec as `key1=value1,key2=value2` go in the optional `otlp_headers`. gRPC is rejected when configuring. Both settings live in the Claude.ai admin console under Organization settings > Office agents.